A customer-support software company has grown its Claude API usage sharply, and the lead developer assumed a higher usage tier would bring cheaper tokens. Standard usage tiers all pay the listed model pricing. Volume discounts might be available to high-volume users, but they are negotiated case by case. Academic and research discounts might be available as well.

The company's path is enterprise pricing. Enterprise customers with specific needs can arrange custom rate limits, volume discounts, dedicated support and custom terms. To open that discussion, the developer emails sales@anthropic.com or contacts sales from the Claude Console at https://platform.claude.com/spending/rate-limits. Until terms are agreed, the budget should use the listed per-model rates.